**Adding Snowflake from Claude's connectors in Claude Tag**

**Claude's connectors** is the tab where an admin adds the Snowflake connector to Claude Tag. It is found at **Organization settings > Claude Tag > Claude's connectors**. From there the admin clicks **Add**, selects **Snowflake**, fills in the connect form with the programmatic access token and the account's host, and clicks **Connect**, which saves the connector.